On his laptop, a research computing analyst switches between several clusters during the day, and he worries that an automated design session will send a command to whichever one he used last. The first rule in the cluster guide for Binder Gauntlet, the binder design skill in Anthropic's anthropics/life-sciences repository, is called "Stay in the box" and addresses exactly this. The user pastes it into the first message of the Claude Code session. It tells the session to put the context and namespace explicitly on every `kubectl` command, never relying on whatever the current context happens to be:

```
kubectl --context <ctx> -n <namespace> get job
```

On a Slurm site, every `sbatch` submission names the partition in the same way. The rule ends with a flat prohibition: "No cluster-scoped command, ever."